**What's a "vault" on the Claude API platform, and is creating one logged anywhere?**

A vault is a workspace-scoped container that stores credentials, which agents use to access external tools. Creating one is logged in the Compliance API: `GET /v1/compliance/activities` returns a `platform_vault_created` activity for it.

The activity's `vault_id` string names the new vault, in a form like "vlt_01HX...". A `workspace_id` can accompany it, but that field is optional and can be null. An excerpt:

```json
{
  "type": "platform_vault_created",
  "vault_id": "vlt_01HX...",
  "workspace_id": "wrkspc_01HX..."
}
```

This type covers the vault itself. Adding a credential to a vault is recorded under its own type, `platform_vault_credential_created`.